# Questions and answers: Claude Code storage behavior that depends on version

Four pieces of Claude Code's on-disk behavior changed at specific versions. Throughout, the "sweep" is the automatic cleanup that deletes session data older than the `cleanupPeriodDays` setting (30 days by default).

**Can the sweep delete auto memory?**
From v2.1.228, no. Auto memory is the set of notes Claude keeps for itself across sessions in `~/.claude/projects/<project>/memory/`. Its files are left alone, and the directory goes away only after being empty for the whole retention period. Before v2.1.228, folders inside it were treated as session data, and old files beneath the directory could be deleted.

**Why do new images no longer show up in `image-cache/`?**
`~/.claude/image-cache/<session>/` was used for attached images by v2.1.274 and earlier. Versions after that put pasted and attached images in a per-session `images/` directory inside the temp directory that `CLAUDE_CODE_TMPDIR` controls. Leftover `image-cache/` directories from other sessions are removed by the sweep without waiting for the cutoff.

**Why is there a `.env` file in `file-history/`?**
The main contents of `~/.claude/file-history/<session>/` are pre-edit snapshots of files Claude changed, which support checkpoint restore. On v2.1.359 or later it also holds copies of some gitignored `.env` files from removed worktrees. Like the snapshots, they are plaintext and are deleted after `cleanupPeriodDays`.

**Will a file saved by `/copy` stay around?**
Not indefinitely on v2.1.361 or later. `/copy` saves into Claude Code's temp directory, and those files are deleted when they pass the `cleanupPeriodDays` age. Moving a file such as `response.md` out of the temp directory keeps it.